The dpa-review skill in the privacy-legal plugin of Anthropic's claude-for-legal repository requires every citation in a Data Processing Agreement review to show where it came from. Tool-retrieved citations keep `[Westlaw]`, `[Commission / regulator site]` or the MCP tool name. Web-search citations remain `[web search — verify]`, and citations supplied by the user remain `[user provided]`. The skill says never to strip or collapse these tags. It explains that tiering surfaces the real verification work, because "a reader who verifies everything verifies nothing."